`content_sha256` is the precondition carried by memory uploads from the Python SDK's `EnvironmentWorker`, the class that syncs a session's memory store in the docker-memory demo of anthropics/claude-quickstarts. Because of it, two sessions sharing one memory store merge cleanly as long as they write different files. If both race on the same file, the session that loses the race has its push dropped, and the file is not corrupted.